After an estate review turns up an unfunded trust and a missing beneficiary, Denise wants those problems tracked so they don't slip after the meeting, but she wants to see them before anything lands in her client records. Step 8 of the estate-and-tax-brief skill, titled "Write Follow-Ups Back to the CRM," handles this in Anthropic's Claude for Financial Advisors plugin.

The skill tells Claude to draft one CRM task for each flag the brief surfaced, a flag being a prioritized mismatch such as a titling problem or beneficiary gap. Each draft carries three parts:

- a description
- a priority
- a suggested owner, either the advisor or the household's estate attorney

Claude is told to show the full draft list to the advisor before creating anything. These follow-ups are offered only where a CRM was actually reached during the run.